`/weekly-crm-summary` is a slash command in the Windsor.ai for CRM plugin, which is listed in the Claude marketplace. It sets the last 7 days in a customer relationship management (CRM) system against the 7 days before. Five measures are covered in the comparison: new contacts, new deals, won deals, won revenue and open pipeline.